**Who controls whether my Skill gets online in claude.ai?**

*I assumed the Skill's author decides, maybe through something declared in the Skill. I want mine to always have web access.*

On claude.ai, the deciding factor is user or admin settings. Depending on those settings, an Agent Skill might have full network access, partial access or none at all. Two people running your Skill can therefore end up with different levels.

Since you can't count on one level, plan the Skill for the settings its users will have, and consider what it does when the network is limited or absent. The support article "Create and edit files with Claude" has more detail on network access in claude.ai.